Sample incident data in Anthropic's On-Call Kit, the reference implementation for putting Claude in a team's incident channel, comes in the form of made-up incident threads. The oncall-kit repository on GitHub keeps this test-fixture corpus under `test-fixtures/corpus/threads/`. One example describes a frozen queue caused by a stale lease after a coordinator deploy, dated 2026-06-29 and handled by an invented responder called Priya Shah. It carries the explicit label "FICTIONAL — test fixture", so the outage it narrates should never be treated as real. That file is `INC-2032.md`.